**Livestreams, RTMS and stream ingestions compared (Zoom Video SDK API)**

Three streaming-related features share the Sessions tag in the Zoom plugin's Video SDK API reference, found in the anthropics/knowledge-work-plugins repository. Sessions holds 21 of the 38 operations that the reference lists; Byos Storage and Cloud Recording have 6 each, and Video SDK Reports has 5. Altogether those four tags cover 28 path templates.

| Feature | Path | Methods |
|---|---|---|
| Session livestream | `/videosdk/sessions/{sessionId}/livestream` | GET, PATCH |
| Livestream status | `/videosdk/sessions/{sessionId}/livestream/status` | PATCH |
| RTMS app status | `/videosdk/sessions/{sessionId}/rtms_app/status` | PATCH |
| Stream ingestions | `/videosdk/stream_ingestions` | GET, POST |
| One stream ingestion | `/videosdk/stream_ingestions/{streamId}` | GET, PATCH, DELETE |
| A session's ingestions | `/videosdk/sessions/{sessionId}/stream_ingestions` | GET |

A livestream is always addressed through its session. GET returns the live stream details, PATCH on the same path updates the stream, and a separate PATCH on the `status` path changes the livestream status.

Realtime Media Streams (RTMS) has a single listed operation. `updateSessionRtmsAppStatus` updates the RTMS app status for a session, and it too is reached through the session ID.

Stream ingestions are organized differently, because they have their own top-level collection. POST to `/videosdk/stream_ingestions` creates one and GET lists them. An individual ingestion is then read, updated or deleted by its `streamId`. The session-level path is listed only with GET, which returns the streaming ingestions for that one session.